Combining a mounted repository with the GitHub MCP server in Claude Managed Agents means filling five fields in Go. `Agent` references an already created agent by ID, and `EnvironmentID` names the environment. `VaultIDs` attaches the vault in which the GitHub MCP credential is stored. `Resources` mounts the repository along with its own `AuthorizationToken`, and `AsyncTools` is set to `OfEnabled`. Together they form an `anthropic.BetaSessionNewParams`, which goes to a single `client.Beta.Sessions.New` call.

```go
params := anthropic.BetaSessionNewParams{
    Agent:         anthropic.BetaSessionNewParamsAgentUnion{OfString: anthropic.String(agent.ID)},
    EnvironmentID: environment.ID,
    VaultIDs:      []string{vault.ID},
    Resources: []anthropic.BetaSessionNewParamsResourceUnion{
        {OfGitHubRepository: &anthropic.BetaManagedAgentsGitHubRepositoryResourceParams{
            URL:                "https://github.com/org/docs",
            MountPath:          anthropic.String("/workspace/docs"),
            AuthorizationToken: "ghp_your_github_token",
        }},
    },
    AsyncTools: anthropic.BetaManagedAgentsSessionAsyncToolsParamsUnion{
        OfEnabled: &anthropic.BetaManagedAgentsSessionAsyncToolsEnabledParams{},
    },
}
session, err := client.Beta.Sessions.New(ctx, params)
```